**Q: How do I start and end a voice call in Claude Code? Desktop and phone, please.**

**Claude Desktop or claude.ai/code:** Open a Claude Code session, click "Talk to Claude" in the prompt box, and start talking. Click "End call" to hang up.

**Claude Mobile (iOS and Android):** Open a cloud session, tap the voice mode icon (the sound wave symbol), and speak. Tap the X to hang up. If the icon is missing from the cloud session, update the app.

On the call, Claude replies aloud and hands your requests to the session, while permission prompts and plan approvals appear on screen for you to answer. Voice calls are a beta feature on Pro, Max, Ultra, and Team plans.